**Q: My teammates repeat the same few workflows with Claude, and I'd love to package those so anyone can kick one off without much effort. I'm writing an MCP server anyway. What should I build them as?**

Build them as prompts. A Model Context Protocol (MCP) server has three primitives (tools, resources and prompts), and prompts are the choice when you want predefined workflows that users can reach easily. Your teammates stay in control: they decide when a workflow starts through a direct action like a button click, a menu selection or a slash command.

A tool would put the timing in Claude's hands, because the model decides when tools are called. A resource is meant for getting data into your app. Since you want people to launch a ready-made workflow when they choose, the prompt is the primitive that matches.